Tomasz, a site reliability engineer, wants Claude API traces sent to the collector his team hosts. He copies the address from an old config file: `http://user:pass@203.0.113.7:4318?tenant=ops`.

That address breaks several rules for `endpoint_url`, the body parameter of `POST /v1/organizations/telemetry_destinations` that holds the base URL of a collector's OTLP/HTTP endpoint. For a Claude API telemetry destination, the URL:

- must use `https`
- must name a hostname, not an IP address
- must use port 443 if a port is given
- must not contain a query string, a fragment, or a username and password
- must be at most 2,048 characters long

Tomasz puts the collector behind a hostname that serves HTTPS on port 443 and moves the credentials into the destination's `headers` map, which the API sends with every delivery.

```json
{
  "endpoint_url": "https://gateway.example.com",
  "workspaces": {"type": "all"}
}
```